Agents that haven't been created yet are covered too when you give an MCP server's authorization server the ID of the workspace where your Claude Managed Agents sessions run, along with all current agents there. Listing agent IDs works differently: each agent calling the server within a multiagent session has to be included, while an inline agent takes the session agent's identity. Either value might be required during issuer registration for workload authorization grants (WAG), a Claude API beta available by request.